**With a `.catch` handler on my Claude Code mod's command guard, the command can never slip through, correct?**

There's still a gap. The `.catch` error handler has its own time limit, and it's a shorter one. Should the handler itself throw or time out, Claude Code skips the hook as though no handler were attached. If your guard hadn't called `next` by then, the command proceeds just as it would without the mod.

So keep the handler quick and simple, such as a test and a return:

```javascript
on('tool.call', { tool: 'Bash' }, guard).catch(async ($, e, next) => {
  if (next.called) return next(e)
  return { deny: 'The command guard failed: ' + next.error.kind }
})
```

Here `guard` is your hook function.